**GKE maintenance exclusions for clusters running `cma-sandboxes`**

A GKE maintenance exclusion keeps GKE from upgrading a cluster before its operator is ready. For self-hosted Claude Managed Agents sandboxes installed with the `cma-sandboxes` Helm chart, it buys time for the migration from the `v1alpha1` to the `v1beta1` Agent Sandbox API. The "no minor upgrades" exclusion is enough on GKE 1.35, and on 1.36 from 1.36.3-gke.1767000. A cluster on an earlier 1.36 patch, or on 1.37, needs "no upgrades", and that kind lasts 90 days at most.